**More keys don't raise the request limit**

Priya builds spending dashboards for an agency with many divisions. Her nightly import is slow, so she plans to create four separate keys and run four workers at once, expecting four times the speed.

Her keys are tenant usage keys, a beta feature of Claude for Government that lets a script read usage and estimated cost across a tenant's organizations through the Analytics API. Their rate limit is shared: at most six requests per minute across all of the tenant's usage keys, and at most two requests at the same time. Four keys draw on the same six requests, and four simultaneous workers would exceed the limit of two.

Priya should run no more than two requests at once and keep the total from every script and key at six per minute or fewer. Adding `group_by[]=organization_id` splits the rows by organization, so she doesn't need a separate query for each division.